# How to place Claude Code in the right sidebar of VS Code

Claude Code, Anthropic's agentic coding tool, has a VS Code extension. Version 2.0.56 gave the extension support for VS Code's secondary sidebar, which allows Claude Code to be displayed on the right while the file explorer stays on the left.

1. Check the editor version. The secondary sidebar support applies to VS Code 1.97+.
2. Check that Claude Code is at 2.0.56 or later, since that release introduced the feature.
3. Set sidebar as the Preferred Location in the config. The layout requires this step.

## Related changes from nearby releases

Streaming message support reached VSCode in 2.0.57, one release after the sidebar work, and it displays responses in real time. That release also changed what happens when a plan is turned down: a feedback input appears on rejection, and the user can tell Claude what to change.

For people who also work in a terminal, 2.0.56 added a setting that enables or disables the terminal progress bar (OSC 9;4).

## A feature that was withdrawn

Version 2.0.60 added VSCode support for several terminal clients connecting to the IDE server simultaneously. It lasted one release. Version 2.0.61 reverted it because of responsiveness issues, so a setup that relied on simultaneous terminal clients in 2.0.60 lost that support on moving to 2.0.61.